**The HMAC key for Inference hooks**

The HMAC key is the set of bytes with which an AI security server recomputes Anthropic's signatures in Inference hooks (Claude Enterprise only). It comes from the signing secret: drop the `whsec_` prefix and decode the remainder with a standard base64 decoder. URL-safe decoders yield wrong bytes whenever the secret contains `+` or `/`, as it does most of the time. Inside a Python verifier, reject when decoding fails or the key is empty, because anyone could forge a signature against an empty key.

```python
try:
    key = base64.b64decode(secret.removeprefix("whsec_"), validate=True)
except ValueError:
    return False
if not key:
    return False
```